Six interviews convinced a researcher at a payroll software company that customers struggle with year-end reports. He wonders whether the wider customer base says the same thing when it writes to support.

Connecting a user feedback tool lets the Design plugin's `/research-synthesis` skill check. The skill, found in Anthropic's anthropics/knowledge-work-plugins repository, refers to such a tool by the placeholder `~~user feedback`. If that connector is in place, the skill tells Claude to do two things. The first is to pull support tickets, feature requests and NPS responses to supplement the research data. The second is to cross-reference themes with real user complaints and requests.

For this researcher, the year-end theme from his interviews would be compared with what customers have complained about and asked for. Both steps depend on the connector. Without it, the command still works standalone on the material he supplies.